**When a developer can't sign in to Claude Code**

If the enterprise auth option doesn't appear when a developer signs in to Claude Code, the usual remedy is to update and then restart the terminal:

```bash
claude update
```

A developer who needs to switch to a different account signs out and signs back in, using two commands in this order:

```text
/logout
/login
```

Updating, restarting the terminal afterward, and switching accounts are the most common fixes for login problems.